Pasting a token into a notes file seemed handy to a developer at a kayak rental marketplace. The next morning, her Python script that lists service accounts through `client.beta.organization.service_accounts` gets a 401 with the saved value.

An `org:admin` OAuth token from an interactive `ant` CLI login is short-lived, so a saved copy goes stale. The CLI can print the access token of the `admin` profile on demand, and the shell captures it in the variable that the default SDK client and the CLI read automatically:

```bash
unset ANTHROPIC_BASE_URL
export ANTHROPIC_AUTH_TOKEN=$(ant auth print-credentials --profile admin --access-token)
```

Whenever an Admin API request returns 401, she runs the same export again. Unsetting `ANTHROPIC_BASE_URL` keeps a proxy or gateway named there from getting the token. `ANTHROPIC_API_KEY` must stay unset in that shell too, because the API key wins when both variables are set.